A Python script might hold a report as bytes in a variable in one case and as a saved file in another. The Anthropic Python SDK covers both. Bytes travel inside a tuple together with a filename and a content type, while a saved file is referenced by its path. Both are passed as `file` to `client.files.upload()`:

```python
from pathlib import Path
from anthropic import Anthropic

client = Anthropic()

# From memory
client.files.upload(
    file=("file.txt", b"my bytes", "text/plain"),
)

# From disk
client.files.upload(
    file=Path("/path/to/file"),
)
```

With the SDK's async client the interface is identical, and the contents of a `PathLike` file are read asynchronously and automatically.